What should a pest-control dispatcher's assistant look at when Claude declines to answer? Its developer currently searches the reply text for apologetic phrases, then resends blindly to another model, server tools included.

The Messages API response has a structured field for this. On a refusal, `stop_details` has `type` set to `"refusal"`. With the fallback credit beta (`fallback-credit-2026-07-01`, sent on both requests), that object carries two fields meant for the retry:

- `fallback_credit_token` goes into the retry's `fallback_credit_token` parameter, so the retry is billed as if the conversation had been on the second model all along.
- `fallback_has_prefill_claim` tells the app whether the partial answer can be continued on the second model.

Not every refusal includes a token. A retry sent without one can run server tools again and bill them again, so check for the token before resending a tool-heavy request.